`IZoomVideoSDKRawDataPipeDelegate` is the Zoom Video SDK interface that an application implements to receive raw video and share data. The Zoom plugin's Video SDK Linux guide shows two callbacks on it. `onRawDataFrameReceived` delivers a YUV420 frame as a `YUVRawDataI420*`, and `onRawDataStatusChanged` takes a `RawDataStatus` value and signals video turning on or off.

```cpp
class VideoDelegate : public IZoomVideoSDKRawDataPipeDelegate {
public:
    virtual void onRawDataFrameReceived(YUVRawDataI420* data) override {
        // Process YUV420 frame
    }

    virtual void onRawDataStatusChanged(RawDataStatus status) override {
        // Video on/off
    }
};
```